**What does a failed model request look like in a trace?**

*Q: I'm fairly new to this. I want a chart of Claude Code API failures grouped by cause. Do I need to parse error messages?*

On Claude Code v2.1.268 or later you don't. The `claude_code.llm_request` span, exported by the tracing beta for model requests, has a `success` attribute set to `true` or `false`. When the request failed, the span adds `status_code` with the HTTP status code, `error` with the error message, and `error_class` with a short token such as `api_timeout` or `server_overload`. Filter on `success` being `false` and group by `error_class`. Versions before v2.1.268 don't send `error_class`, which leaves `status_code` and `error` to work from.